**`content_scan` on a Plugins API plugin object**

`content_scan` holds the scan result for a plugin's served version (the one members receive) in the Claude Enterprise Plugins API. It is `null` when that version was never scanned, and otherwise it is an object with `status`, `assessment`, and `reason`. The `status` is `processing` while the scan runs, `completed` when it is done, or `errored` when no result can be reported. The object describes one scan. When a version has several, the API reports the newest completed one, if any, even when a later scan is `processing` or `errored`.